**Q: Our own tools stream their inputs in fine-grained mode, and we want to add Claude's computer toolset to the same request. Is that still possible?**

Yes, but not through the beta header. A request that combines `fine-grained-tool-streaming-2025-05-14` with `computer_toolset_20260801` returns a 400 error.

Take the header out and opt in tool by tool: set `eager_input_streaming: true` on each user-defined tool that needs fine-grained streaming.

Be careful with the halfway state. If the header is gone and a tool lacks the field, the request succeeds and fine-grained streaming is simply off, with no error to alert you. Before shipping, list the user-defined tools that relied on the header and confirm that each definition has `eager_input_streaming: true`.